**Claude button: what can be customized**

The Claude button is the branded control that starts either sign-in with Claude or a Linked billing approval in Claude Platform OAuth, which is in beta. Both versions of the button share one design, and a developer may alter only two things about its look: its size, and whether it appears as the light or the dark button. Everything else is fixed. The font, the colors, and the size of the Claude logo compared with the words stay at their specified values.